Lucia, a sales analyst, has just added two cells to her Jupyter notebook and wants Claude to rewrite the one that draws her regional chart. She worries that Claude will work from an older version, and last time the chart vanished after Claude's edit.

The Claude Code VS Code extension can edit Jupyter notebooks, and two habits address her worries. First, she saves the notebook before asking for an edit, so that Claude works from her latest cells. Then she sends her request in the chat panel's prompt box. Second, after Claude replaces a code cell, she reruns that cell to restore its output. For her chart, the order is to save, ask Claude for the edit, and rerun the replaced cell to bring the chart back.